Priya runs customer research at a furniture retailer. She wrote an Agent Skill, a set of instructions in a `SKILL.md` file that an agent follows for a task, to summarize survey results. Three paragraphs of it explain how a summary should look, yet every summary arrives with different headings in a different order.

The fix is to replace that description with a template. When an Agent Skill needs output in a specific format, the skill should show the format itself. Agents pattern-match well against concrete structures, so a template is more reliable than prose that describes the layout. Priya deletes the paragraphs and writes this in `SKILL.md`:

```markdown
# [Survey name]

## Top themes
- Theme with supporting data

## Suggested changes
1. Specific change
```

The bracketed text and sample lines mark what the agent fills in.